Do 163 tokens of reasoning that the developer never saw carry over into the next call? In one Claude API example they did. The opening request took 64 input tokens and produced 505 output tokens, with the 163 hidden ones among them. The next request measured 583 input tokens. The model was Claude Opus 5.5, which keeps earlier thinking by default, and the numbers show that a kept thinking block counts at its full length.